**Q: New to this. On my Mac, Claude Science tried to install PySide6 with `pip` and got `Operation not permitted`. Does that mean I can't use the package?**

There is another install route to try: ask Claude to add the package with its packages tool instead of `pip`. A message like "Add PySide6 with your packages tool" is enough.

The error comes from the sandbox that Claude Science (beta) runs code in when you use **Run directly on this Mac** or remote control. As a protection for your Mac, the sandbox blocks some file names that Mac apps use, and `pip` can fail as a result. PySide6 is one example, and the same fix applies when `pip` can't install another package and shows that error.